People who want to stop paying for Claude but still use the rest of their current billing period don't need to wait for the last day. Paid access continues through the end of that period, and only then does the plan stop. This is how cancellation works for the Claude Pro, Max, and Ultra subscriptions, where the end of the billing period is the effective date.